**`stop_reason` says `max_tokens`, but there's nothing to resume with**

*I thought enabling Resumable Messages meant every truncated Claude response gets a token. And can I use a missing `stop_details` to detect the final response?*

Neither assumption holds. With the Resumable Messages beta enabled, every response has `stop_details`, including the last one of a turn, so its presence tells you nothing. Look for an `available` token first, and read `stop_reason` when there isn't one.

A value such as `end_turn` means that the turn ends. A `stop_reason` of `max_tokens`, `server_timeout` or `pause_turn` without an `available` token means that `stop_details.resumption` has another type, such as `unavailable`. Your response falls in that second group, and it needs its own branch, separate from both normal completion and resuming.